**Q: I look after one service, and bugs trickle in all week. Whenever Claude and I hit a gotcha during a fix, I have to explain it again next time. Any way around that?**

Create a Claude Code project for that service. An area you keep feeding is one of the kinds of work that projects suit: paste the bugs, stack traces, and review requests into the project conversation as they reach you, and Claude routes them to threads that do the work.

For the gotchas, tell Claude to remember the pitfall after the fix. It's then stored in project memory and is there for the next fix. Projects is in public beta on Pro, Max, Ultra, Team, and Enterprise plans.